**`requestState`**

`requestState` is an optional field of `InputRequiredResult`, the result with which a Model Context Protocol (MCP) server asks for more input under the 2026-07-28 specification's Multi Round-Trip Requests (MRTR) pattern. It is an opaque string that has meaning only to the server. Clients MUST NOT inspect, parse, modify or make any assumptions about its contents.

```json
"requestState": "AEAD-protected blob"
```

The value shown is an example placeholder and tells a client nothing about the format.